The value 300000 replaced 64000 as the upper bound of one Claude Code retry setting on November 12, 2026, when version 2.1.323 was released. Values above 64000 and up to 300000 came within the allowed range with that release. The bound belongs to the overloaded-retry maximum delay variable, whose full name is `CLAUDE_CODE_OVERLOADED_RETRY_MAX_DELAY_MS`.